At a logistics company, the Java style guide demands `private` fields with accessor methods. A developer extracting shipment details from carrier emails wonders what key names will appear in Claude's JSON, especially for one old accessor that doesn't start with `get`.

With structured outputs, the Claude Java SDK derives a JSON schema from a class. For a `private` field that has a `public` getter, the property name comes from the getter. A `private` field `myValue` paired with a `public` method `getMyValue()` yields a property called `"myValue"`. A getter with a non-conventional name needs the Jackson annotation `@JsonProperty` on the method.

```java
static class Shipment {
    private String trackingCode;
    private String carrier;

    public String getTrackingCode() { return trackingCode; }

    @JsonProperty
    public String carrier() { return carrier; }
}
```

Here `getTrackingCode()` produces `"trackingCode"` without any annotation, while `carrier()` is annotated because its name breaks the convention.